**Decision guide: three ways to verify Sign in with Claude ID token signatures**

Anthropic signs the ID tokens of Sign in with Claude, a beta feature, using ES256 or RS256. This guide applies in two situations: the token's algorithm differs from the one your library or service expects, or you have no library at all. To tell whether you are in the first situation, put the `alg` value from the rejected token's header next to the algorithm your software is expecting.

Go through the questions in order and stop at the first yes.

1. **Does your software expect RS256 but have the ability to verify ES256?** Set it to ES256. A Spring Security application, for instance, does so by configuring a resolver for OAuth 2.0 login whose expected algorithm is ES256. A team on WorkOS changes the WorkOS **ID token signing algorithm** to ES256, found under **Advanced settings** for the OIDC connection. That WorkOS field has the same name as a Claude Console setting, but it governs only what WorkOS accepts.
2. **Is your software unable to verify ES256?** Switch the app to RS256. This happens in the Claude Console and requires the Admin role in your organization. From the OAuth apps page, open the app, go to **Settings**, choose **RS256** for **ID token signing algorithm**, and click **Save changes**.
3. **Is there no library that selects the signing key for you?** Verify the signature in your own code, with a cryptography library for your language.

Whichever path you take, checking the ID token's claims comes after the signature passes.